To learn who recently changed a value in a sheet and when it happened, right-click the cell in question and select "View history." The recent edits it lists cover that cell or its row. You can do this yourself, without asking Claude, in Claude Sheets, Claude's built-in spreadsheet, available as a beta on Pro, Max, Ultra, Team, and Enterprise plans.